**Full content is on, and my non-streamed Claude calls show the reply in OpenTelemetry. Some streamed ones have no `gen_ai.output.messages`. What's different?**

Streaming adds conditions, and they depend on which side emitted the `anthropic.messages.create` span. `gen_ai.output.messages` holds the response's `content` and needs Full content in every case.

On the Anthropic SDK's span, a streamed Messages request gets the attribute only when your application reads the stream the way Anthropic's "Tracing a stream" guidance describes. On the Claude API's span, the condition concerns interrupted streams: if the stream fails or your application stops it, the attribute is present only when the API had already finished the response. Check how the code consumes the stream, and whether the stream was cut short.